A session's repository clone in self-hosted Claude Managed Agents is not refreshed by the server. The session starts with the repository cloned in its sandbox, and commits that reach the Git host later don't appear there automatically. When the agent needs newer commits, tell it to fetch them.